**Before and after: redrawing a research pipeline**

A research pipeline on Claude Managed Agents (beta) did all of its Claude API work from inside a `limited` cloud sandbox, where the API rejects some calls. Four pieces were on the list to move.

| Piece | Before | After |
| --- | --- | --- |
| Summary that the agent reads mid-session | Sandbox script with a contractor's key | Custom tool |
| Handoff from a collector agent to a writer agent | API call from the sandbox | Multiagent orchestration |
| Self-hosted worker | Started in the sandbox | The team's own infrastructure |
| Saving a new vault credential | Sandbox script | CI job |

**The summary.** Because the agent needs the result during the session, the call now sits behind a narrow custom tool. The team's application runs the tool and checks each input. Pasting in a key from the session's organization (the one running the session) was rejected: the agent's tool settings, approvals and budget don't apply to calls that sandbox code makes with such an API key or access token. The same gap exists for a trusted organization's credentials, whose calls follow that organization's data retention, encryption and region settings.

**The handoff.** Multiagent orchestration qualified on two counts. Both agents can run in the session's organization, and they can safely share a single sandbox with its files and vault credentials. Had either condition failed, a custom tool or calls from the team's servers would have been the choice.

**The vault job.** The old script archived a credential and then saved its replacement. From a sandbox, that sequence is dangerous: once an archive or delete call on a vault or vault credential succeeds, the old credential is unusable, even if the save fails. Calls that save vault credentials belong on your own machine, CI or servers.